**Finding the answer, then wording it**

Mei trains new agents at an education software firm and sees two separate weaknesses. Trainees trust the first document they find, and their replies swing between stiff and overly casual. She asks which parts of Claude's support plugin deal with each.

Anthropic's Customer Support plugin splits the two concerns between two skills. The `customer-research` skill covers multi-source research methodology, source prioritization and answer synthesis, so it addresses how to look in several places, which sources to rank higher and how to combine them into one answer. The `response-drafting` skill covers communication best practices, tone guidelines and templates for common scenarios, so it addresses how the reply reads. Mei can point to `customer-research` for the first weakness and `response-drafting` for the second. The plugin's commands for the same areas are `/research` and `/draft-response`.